An attempt to empty a customer-held S3 bucket created by Anthropic's Enterprise Frontier Safeguards (EFS) CloudFormation template runs into a deliberate block: no request, from any principal, can permanently delete an object version under `slab/` or `safeguards-data/slab/`. The bucket's lifecycle rules do keep removing versions in those folders. The block is a `Deny` on `s3:DeleteObjectVersion` with `Principal: "*"`, and it lives in the bucket policy under the statement ID `NobodyHardDeletesSlabVersions`. Take that statement out before emptying the bucket.